The founder of a machine learning startup has a board meeting coming, and a director has asked how much financing activity the sector saw in recent weeks. She wants one slide she can drop into her deck.

The S&P Global plugin for Claude lists an example prompt for what it calls an industry deal flow digest:

"What deals closed in AI/ML this month?"

The listing says this question produces a single-slide .pptx file. The slide summarizes recent funding round activity across the sector and includes key takeaways, with the content sourced from S&P Capital IQ. The prompt names a sector and a period in ordinary language, and the answer arrives as a PowerPoint file, which is the format her board materials already use. With the plugin added from the Claude Marketplace, she can ask the question as written.